Anthropic's Zero Data Retention (ZDR) program has no application on Amazon Bedrock. On Claude Platform on AWS it exists but must be requested: the organization asks its Anthropic account representative, under the same policy as the first-party Claude API. Two confirmations belong before the migration of any production workload that depends on data-retention guarantees. ZDR must be enabled for the organization, and it must apply to the models in use.